`client.Beta.Messages` is how the C# and Go Anthropic SDKs spell the call path covered by the refusal-fallback middleware, the opt-in interceptor that resends a request Claude declined (`stop_reason: "refusal"`) to a fallback model. The other languages write it differently:

| SDK | Call path |
| --- | --- |
| C#, Go | `client.Beta.Messages` |
| Java | `client.beta().messages()` |
| PHP | `$client->beta->messages` |
| Remaining SDKs, such as Python and TypeScript | `client.beta.messages` |

The middleware must be registered to run, and a streaming request can still return a refusal without a resend.